To see how much one customer used in the past week or the past 90 days under Claude Platform OAuth linked billing (beta), click that customer's profile in the Claude Console and view the 7, 28 or 90 day range. The list you click from gives a 28-day view per profile in three figures: **Requests**, **Tokens** and **Your spend**. That list is the User profiles page (platform.claude.com/customers/user-profiles). Linked customers of a single OAuth app can be found on its **Overview** tab too.